A school district's budget analyst, Darnell, already relies on Claude to run code over spending figures and to produce written reports. He would like to save his standard procedure so that he stops describing it each quarter, but he worries that saved instructions might not fit with the abilities he already uses.

Anthropic's "Complete Guide to Building Skills for Claude" speaks to that concern. A skill is a set of instructions, packaged as a simple folder, that teaches Claude how to handle a specific task or workflow. According to the guide, skills work well with Claude's built-in capabilities, and it names code execution and document creation as examples. Those are the two capabilities Darnell depends on. He can write his quarterly procedure as a skill, with steps that involve running code and steps that involve creating the report.